The AWS account that owns a Claude Enterprise Frontier Safeguards (EFS) S3 bucket deserves thought before you share it. Anyone in it with wide S3 and KMS rights, or able to create IAM roles, can read transcripts, review files and file metadata, delete files and cut off Anthropic's access. Role names in the account matter too. The bucket policy refuses roles whose names start with `anthropic-efs-`, except pathless roles in the account where the prefix is followed by the bucket's 20-character digest and a hyphen. Leave the prefix out of the name and path of your own roles, including the one running Terraform.